A legal operations manager notices that every lawyer on the team opens new disputes differently. Some keep notes in email and some keep almost none, so nobody can compare one case file with another.

Matter Intake, an agent in the `litigation-legal` plugin of Anthropic's Claude for Legal repository, provides uniform intake for a new matter. Each time it runs, it writes `matter.md`, writes `history.md`, and appends to the log. A lawyer starts it with:

```
/litigation-legal:matter-intake
```

If the team opens each matter this way, every one begins with the same two files and an entry in the log. The plugin can be installed in Claude Cowork or Claude Code. What the agent writes is a draft for attorney review, like all output from the Claude for Legal plugins.